A backend developer generates Model Context Protocol (MCP) tool names by joining a service name, a module name and a function name. A few results run past 80 characters, and he wants to know where to draw the line.

SEP-986, the MCP proposal on tool name format (created 2025-07-16, Final status), says that tool names SHOULD be between 1 and 64 characters long, inclusive. Under that rule a single character fits, exactly 64 characters fit, and an empty name or one of 65 characters falls outside the range. The proposal chose this limit as generous enough for most use cases while preventing abuse. To follow it, he would shorten his 80-character names to 64 or fewer.

SEP-986 does not reflect changes made after finalization, so he should check the current MCP specification and its changelog for the authoritative length requirement.